Deleting blocks from past turns alters `messages`, a field that has to match when a retry on another model redeems the token from a Claude refusal. The fallback credit beta leaves the handling of certain earlier-turn blocks to the API, so the application passes them back instead of filtering them out. The blocks in question are those of type `thinking`, `redacted_thinking` and `connector_text`.